A maintenance engineer sends claude-fable-5 a 4000×3000 photo of a control cabinet. The terminal labels are sharp on her monitor, yet the model can't read them, and rewording the prompt changes nothing.

Automatic downscaling explains the symptom. An image that exceeds a Claude model's edge limit or its visual-token limit is scaled down before Claude sees it, and small details shrink along with it. A visual token is one 28×28-pixel patch. claude-fable-5 is a high-resolution-tier model that allows 2576 pixels per side and 4784 visual tokens; her photo costs 15,444. Standard-tier models allow 1568 pixels and 1568 tokens.

Prompting cannot recover detail that is too small at the resolution Claude sees. The Claude Cookbook zoom tool fits here: when Claude asks for a closer look at a region, the tool crops it from the full-resolution original and returns it magnified.